**Q: Hi all! I copied a date tool for my Claude project on Vertex AI, and those percent-sign strings confuse me. What does it return by default, and can I get only the time, or a friendlier date?**

You can get all three from the same Python tool function (a function that Claude calls for extra information):

```python
from datetime import datetime

def get_current_datetime(date_format="%Y-%m-%d %H:%M:%S"):
    if not date_format:
        raise ValueError("date_format cannot be empty")
    return datetime.now().strftime(date_format)
```

With no argument, the default format string `"%Y-%m-%d %H:%M:%S"` produces output like "2024-03-15 14:30:45". Passing a different string changes the result:

```python
get_current_datetime("%H:%M")  # Returns "14:30"
get_current_datetime("%B %d, %Y")  # Returns "March 15, 2024"
```

The first call gives just the time, and the second spells out the month. These values are samples, since the function formats the current moment.